The operator is the one who creates the Kubernetes class that lets self-hosted Claude Managed Agents sandboxes use the standard container runtime. The value `runc` appears twice in it, under `metadata.name` and under `handler`, and the `scheduling` block has to be kept:

```yaml
apiVersion: node.k8s.io/v1
kind: RuntimeClass
metadata:
  name: runc
handler: runc
scheduling:
  nodeSelector:
    cma.anthropic.com/sandbox-node: "true"
  tolerations:
    - key: cma.anthropic.com/sandbox-node
      operator: Equal
      value: "true"
      effect: NoSchedule
```

Once this is saved as `runc.yaml`, the command `kubectl apply -f runc.yaml` creates the `runc` RuntimeClass.